# Editing notes: four claims in a verifier's README

A team wrote a tool that checks its organization's Access Transparency log, the beta, append-only record that Anthropic serves through the Compliance API. Its README made four claims, reviewed below. A *leaf* is the serialized form of an event in the log, and a *checkpoint* is a signed statement committing to all leaves so far.

**"A passing run shows that every access was logged."** Remove this. The log cannot prove that every access was recorded, nor that a recorded event describes the access accurately. Its guarantee is narrower: what Anthropic committed has stayed unchanged since. It also has no effect on what Access Transparency covers or on when events arrive.

**"All fields of a verified event are tamper-evident."** Narrow this to leaf fields. Those match what Anthropic committed byte for byte. A served field that appears in no leaf version, `workspace_uuid` for example, falls outside the proof. A field introduced on events later gains coverage only when a leaf version includes it.

**"The log is certified, so running this tool meets requirements."** Remove this too. Anthropic provides the log for information. It is neither designed nor certified to satisfy any security, privacy, or regulatory requirement, and the customer decides whether it fits their own obligations.

**"The tool detects changes to history it has already verified."** Keep this, and state that it depends on a held checkpoint. Verification against that checkpoint fails when a committed event is later deleted or rewritten, and also when the server presents a different history than before. Because entries can only be appended, nothing can be slipped into the verified portion.